Proof that the API key, the dependencies and the chat loop all function can come from a single exchange with the freshly installed command-line chatbot in Claude Academy's course "Building with the Claude API". The exchange only counts if the content of the reply is right, so the question must be one the learner can judge at a glance. Asking "what's 1+1?" and seeing 2 in the answer meets that requirement. This is how the course has learners verify the baseline of its Model Context Protocol (MCP) starter project.